Priyanka is a data engineer writing her first Bash wrapper around Claude Code. She needs to begin a review in one step and return to that same review further down the script, and she is unsure how to hold on to the conversation between the two steps.

Claude Code's non-interactive mode, `claude -p`, handles this in two lines:

```bash
session_id=$(claude -p "Start a review" --output-format json | jq -r '.session_id')
claude -p "Continue that review" --resume "$session_id"
```

In the first line, `--output-format json` makes Claude Code print JSON, `jq -r '.session_id'` extracts the session ID from it, and the shell stores that value in the variable `session_id`. In the second line, `--resume` receives the stored ID and continues that specific conversation. This pattern suits scripts with multiple conversations, since the alternative flag, `--continue`, takes the most recent one.